**Okay, total beginner here. I just want a little starter house and have no clue what it should look like. Is the house-blueprints part of House Blueprints for Minecraft only for people who already have a design in mind?**

No, needing an idea is one of the cases it covers. The house-blueprints component of the House Blueprints for Minecraft plugin for Claude is intended for anyone who wants to build something in Minecraft and needs help with it, and a starter house is one of its named examples. That help can be an idea, a design, a blueprint, a layer-by-layer plan, a list of blocks or materials, or a schematic.